The Mizuho Financial Group session at Code with Claude, presented by Tatsuto Fujii and Kentaro Someya, offers real examples of moving beyond proofs of concept (PoCs). Its description names four things used in those examples: Claude Code, Skills, MCP and a custom harness. The session covers this material from two perspectives, that of management and that of the development floor.